**Ruby: I thought `api_key:` just took priority over `auth_token:`. Why the `ArgumentError`?**

That priority existed in older releases of Anthropic's Ruby SDK, which raised only when `credentials:` was combined with `config:` and otherwise sent the key if there was one, or else the token. In the release for Claude API version `2026-10-21`, `Anthropic::Client.new` raises `ArgumentError` for any two or more of `api_key:`, `auth_token:`, `credentials:`, and `config:`. Arguments that are `nil` aren't counted.

```ruby
# Raises ArgumentError
Anthropic::Client.new(api_key: api_key, auth_token: auth_token)

# Pass the one you want sent
Anthropic::Client.new(api_key: api_key)
```

A lone credential is used without falling back to environment variables or a profile on disk. These rules cover `Anthropic::Client`; the platform clients retain rules of their own.